**Our plugin marketplace is already in a public GitHub repo. Do I pass the repo URL to `validate_archive`?**

No. Validate Plugin Marketplace Archive (`POST /v1/organizations/plugin_marketplaces/validate_archive`) takes only an uploaded `.zip` of the marketplace directory, and any form field other than the `archive` file part returns a 400. For a marketplace that lives in a public GitHub repository, the Plugins API has a separate endpoint called Validate Plugin Marketplace Repository. Use that one when the content is in a public repository, and use the archive endpoint when you have a `.zip` to upload. The two endpoints share one rate limit of 10 requests per minute per organization. Both are for Claude Enterprise organizations only, excluding those with HIPAA readiness enabled.